**Getting prompt text into Agent SDK telemetry**

By default, a backend receiving OpenTelemetry data from a Claude Agent SDK agent does not see what the prompts said. A team that wants the wording can have it attached to each `claude_code.user_prompt` event and to the `claude_code.interaction` span, the beta trace span covering one turn from prompt to response. This exposes agent-handled content, so it suits only pipelines with approval to store such data. The switch is the environment variable `OTEL_LOG_USER_PROMPTS`, set to `1`.